**How do I see who's in an RBAC group through the Claude API?**

Use the List RBAC Group Members endpoint, which is one of the Claude API's organization endpoints. It takes a GET request, and the group you want to inspect is identified in the path by `rbac_group_id`:

```
GET /v1/organizations/rbac_groups/{rbac_group_id}/members
```

Replace `{rbac_group_id}` with the ID of the RBAC Group, and the call lists the members of that group. The method matters here, because the same path also serves the Add RBAC Group Member endpoint: a GET to `/v1/organizations/rbac_groups/{rbac_group_id}/members` lists members, while a POST to it adds a User to the group.